**Letting chosen commands skip the sandbox in the TypeScript Agent SDK**

A developer using the TypeScript Agent SDK can keep the sandbox on while naming particular commands that run outside it. The model does not request the exemption. When an entry applies, the command leaves the sandbox automatically and the sandbox restrictions do not cover it. The list is empty by default, so nothing is exempted this way until you add entries:

```typescript
sandbox: {
  enabled: true,
  excludedCommands: ['docker *']
}
```

In `SandboxSettings`, which `query()` takes as its `sandbox` option, this string array is `excludedCommands`.